**How a support agent connects to a customer's form**

To connect a support agent with a customer's form, the two sides use a PIN. It is issued when the customer clicks "Need Help?" on the form. After the customer phones support, saying "I need help with loan application", the agent opens a case, types in the same PIN and joins the co-browsing session. This sequence for Zoom Cobrowse comes from the Multi-Step Form Assistance example in the Form Completion Assistant use case of the partner-built Zoom plugin, in Anthropic's knowledge-work-plugins GitHub repository.